# Claude Cowork setup: questions and answers

**What do I need to get started on a computer?**
You need a paid Claude plan and the Claude desktop app. Get the app from claude.com/download, open it, and sign in.

**Is the desktop app the only place Cowork runs?**
No. It is also available on the web and in the Claude mobile app. The difference is local files: Claude works directly with files on your computer in the desktop app, while tasks started from the web or your phone can use connectors but cannot reach local folders. Begin on the desktop whenever the files live on your machine.

**What is a connector, and must I set it up for every task?**
A connector lets Claude reach into an app where your work already happens, such as your email, calendar, team messaging tool, CRM or cloud storage. Setup happens once. After that, the + menu in the message box lets you switch connectors on or off for each task.

**My documents aren't on this computer. What should I connect?**
Cloud storage connectors cover that case: Google Drive, Box, and SharePoint or OneDrive via Microsoft 365. For customer and project data, CRM and project tools include Salesforce, HubSpot, Notion, Asana and Linear. Many users get the most value from connecting email and cloud storage first.

**Could Claude permanently delete a file without telling me?**
No. Cowork has two permission modes, "Ask before acting" and "Act without asking", and in both Claude asks before permanently deleting a file. There is no way to skip that prompt.